**`listen.trusted_proxies` in Claude apps gateway on AWS**

`listen.trusted_proxies` in `gateway.yaml` lists the source ranges whose `X-Forwarded-For` header Claude apps gateway will honor. In Anthropic's AWS example, which is a working example and not a supported production deployment, both the ECS and EKS tracks put an internal Application Load Balancer (ALB) in front of the gateway, so the value is the CIDRs of the ALB's subnets:

```yaml
listen:
  trusted_proxies: [<your-alb-subnet-cidrs>]
```

Every host in those subnets becomes a trusted proxy. Keep your corporate ingress CIDR from overlapping them, and keep untrusted workloads that could spoof client IPs out of them.